`CLAUDE_CODE_REMOTE` and `CLAUDE_CODE_ACCOUNT_UUID` are examples of identity variables that Claude Code's hosting environments own. Claude Code ignores them in the `env` key of every settings file, whether user, project, local, or managed. It treats `CLAUDE_CODE_MESSAGING_SOCKET` and `CLAUDE_CODE_MESSAGING_TOKEN` the same way; these two are variables Claude Code exports itself. Ignoring the socket variable requires v2.1.224 or later, and ignoring the token requires v2.1.228 or later.